An engineering manager named Tobias wants his team dashboard to show how thoroughly Claude reviews code by default, without logging in to check by hand. The Claude Compliance API's effective organization settings endpoint, `GET /v1/compliance/organizations/{organization_id}/settings`, returns the settings in force for an organization, and one of them answers his question.

The string setting `claude_code_review_level` holds the default level for Claude's code reviews. Its value is `low`, `medium` or `high`. Tobias should label the dashboard figure as a default, since it covers only repositories that lack a review level of their own. If his payments repository has its own level, the organization-wide value says nothing about that repository. The `organization_id` in the path is the organization's UUID.